The latency of a large language model, the time it takes to respond to a prompt, can be affected by several factors. Model size is one and hardware capabilities are another. Network conditions can play a part too. The content of the exchange also counts, since the complexity of the prompt and the complexity of the generated response can each influence how long the delay lasts.